**Timeline: The Claude Pro Free Trial Offered With Anthropic's Excel and PowerPoint Webinar**

Anthropic's on-demand webinar "Best Practices: Claude for Excel and Claude for PowerPoint" addresses professionals who want to get past one-off prompts and rely on Claude from first draft to final deliverable, through the habits, setups and techniques that make it a workflow accelerator. Its page carried a 30-day free trial offer for Claude Pro, subject to the Consumer Terms of Service. The terms played out in this order.

**Before April 1.** The offer expired on April 1. Redeeming it required a valid payment method.

**At the start of the trial.** For users in the EU/EEA, starting the trial and accessing Claude Pro meant consenting to immediate performance of the service. Those users also acknowledged that they would lose their right of withdrawal once they had fully accessed the digital content during the withdrawal period.

**Within 14 days of subscribing.** EU/EEA users had the right to withdraw from the contract without giving any reason, unless they had already lost that right in the way just described.

**Thirty days after redemption.** The free trial ended. The subscription then renewed automatically at the Claude Pro price current at that time, plus applicable taxes.

**After the trial.** Renewal continued until the subscriber cancelled.

**At any point.** A subscriber could cancel anytime in account settings.